With dozens of Claude Code slash commands in her team's project, QA engineer Fatima is tired of checking each file by hand. She wants one run that covers them all and reports how many problems turned up.

The testing-strategies reference of the command-development skill (plugin-dev plugin, anthropics/claude-plugins-official) provides `test-commands.sh` for this. It loops over every `.md` file in `.claude/commands` and runs two validators from the same reference on each: `validate-command.sh` for file structure and `validate-frontmatter.sh` for frontmatter fields. Condensed, the script does this:

```bash
TEST_DIR=".claude/commands"
FAILED_TESTS=0

for cmd_file in "$TEST_DIR"/*.md; do
  if ./validate-command.sh "$cmd_file"; then
    echo "  ✓ Structure valid"
  else
    echo "  ✗ Structure invalid"
    ((FAILED_TESTS++))
  fi

  if ./validate-frontmatter.sh "$cmd_file"; then
    echo "  ✓ Frontmatter valid"
  else
    echo "  ✗ Frontmatter invalid"
    ((FAILED_TESTS++))
  fi
done

exit $FAILED_TESTS
```

Every failed check adds one to `FAILED_TESTS`, and the script exits with that count, so an exit code of 0 tells Fatima that nothing failed.